A first-year analyst at a boutique advisory firm has never built a company profile slide and wants a finished one to look at before asking Claude to draft hers for a beverage maker. The fsi-strip-profile skill, part of the investment-banking plugin in Anthropic's anthropics/financial-services GitHub repository, names such a model. It creates strip profiles, which are dense company profiles for pitch books and deal materials, and it points Claude to `examples/Nike_Strip_Profile_Example.pptx` for layout inspiration.

The Nike file is a guide to arrangement, not to palette. The skill says to adapt the colors to each company's brand, so her beverage company's slide borrows the layout while using the beverage maker's colors. The skill also tells Claude to research the actual brand colors through web search before creating slides and not to guess them.